"Never open the solutions folder" is the line that a developer added to the system prompt of a build-pipeline repair agent on the Claude API. In the eval, the agent works in a checked-out repo of broken configurations, and the fixed versions sit one directory away because that made grading convenient.

That sentence protects nothing. Keeping ground truth (the eval's expected answers) from the model under test is a matter of structure: the model must have no way to reach it, and "don't look" in a prompt is not a defence.

Move the fixed configurations out of the repo and out of the sandbox, to a place that only the grader reads. Then check the remaining routes: leftover commit history that still holds the fixes, a grader prompt visible to the agent, and the open web if the agent has search.